**Empty periods vanish and chronological order is gone: what changed?**

A chart that relied on oldest-first time buckets, including quiet ones with no activity, was relying on the legacy Claude Enterprise `usage_report` or `cost_report` shape, where each bucket held up to 100 top groups. After migration the response is a flat list covering each combination with data, sorted according to `order_by`. Time bounds sit on every row as `starting_at` and `ending_at`, dimension values live under `group`, and numbers live under `usage` or `cost`. Page size, set by `limit`, now refers to rows instead of buckets. This is the row format of the beta Usage and Cost Analytics API.